**I left our old API key in the environment as a fallback while moving to Workload Identity Federation. The Anthropic SDK will prefer the federation settings, won't it?**

No, the order runs the other way. `ANTHROPIC_API_KEY` and `ANTHROPIC_AUTH_TOKEN` both win precedence over Workload Identity Federation, which exchanges your identity provider's JWT for a short-lived Anthropic token. With either one set, the SDK authenticates with that credential and doesn't federate. Your leftover key is acting as the primary credential.

Remove whichever variable is present:

```bash
unset ANTHROPIC_API_KEY
unset ANTHROPIC_AUTH_TOKEN
```

Use `unset` rather than assigning an empty string, because an empty value can still win its precedence slot.